**Reusing an agent you already built**

A documentation agent that you created earlier, with its own skills and MCP servers, can take on work from another agent without giving up that setup. Claude Managed Agents (beta) keeps the model, system prompt, tools, MCP servers, and skills of such an agent when you list it in the other agent's `multiagent` block. Put it in `subagents.predefined_agents` for direct delegation, or in `workflows.predefined_agents` so that a dynamic workflow can use it. An agent listed this way is a predefined agent. Amazon Bedrock lacks the `multiagent_20261001` type that this uses.